Claude Fable 5 is a model for problems that were too complex, too long-running, or too ambiguous for earlier models. Its particular strength is end-to-end work, the kind that occupies a person for hours, days, or weeks. Straightforward tasks are handled reliably as well, but an evaluation made up only of simple workloads tends to undersell the model's capability range. The best outcomes are seen by teams that point Claude Fable 5 at their hardest unsolved problems.